**Can the agent tidy up merged branches and tag the build when it's finished?**

It'd be lovely to end each self-hosted Claude Managed Agents session with zero leftovers. Anything I should know before I write that into the prompt?

**Answer:** Neither step is available. Agents in self-hosted Claude Managed Agents can't delete branches and can't push tags, so keep both out of the agent's task and handle them outside the session. Two other Git features are unavailable as well: SSH and Git LFS. Repositories are attached by their HTTPS URL with an access token.

Before you build a workflow around a repository, check it against the Git settings and limits for self-hosted Claude Managed Agents.